# Validating a Preserved-Thinking Migration with Three Arms

On Claude models with preserved thinking, such as Claude Fable 5.2 and Claude Haiku 5.5, each `thinking` block carries a `signature` that records the conversation that produced it: the top-level `system` prompt, the set of `tools`, and every earlier message. When an application's harness (the code that builds each Claude API request) rewrites earlier turns, the record no longer matches. The request then either fails (`error`) or loses the reasoning after the edit point (`drop_block`).

A team that fixes such a harness needs evidence that the fixes worked. If the project has an eval, that evidence comes from the three-arm protocol, an A/B/C experiment in which every arm uses the same frozen set of inputs.

**Arm 1** is the harness in its present form. Its number is the score that the eval has already produced, so this arm requires no new run.

**Arm 2** keeps that harness unchanged and sets `drop_block`. The eval records the `input_transformations` returned with each response, which report the dropped thinking blocks, and joins them to each conversation's score and token usage.

**Arm 3** is the harness after the history-editing fixes have been applied, run once more with `drop_block` set.

The arms differ in a deliberate way. Arms 1 and 2 share the same harness code and differ in the `drop_block` setting. Arms 2 and 3 share the setting and differ in the code. Holding the inputs fixed across all three keeps a change in the test conversations from being mistaken for an effect of the migration.